During a night shift, Olu, an operations technician at a university computing center, sees the Claude Code self-hosted runners hit server errors. He wants to know whether they will keep going back to the same bad connection.

Claude Code 2.1.317 improved this recovery in three places. After a 5xx error other than 501 or 529, a runner's next poll opens a new connection instead of reusing the one that failed. A session on a self-hosted runner behaves likewise: after a 5xx other than 501 or 529, it opens new connections. And when connections stop answering, so that a heartbeat gets no answer, the session opens new connections instead of trying each idle one in turn.

Olu should look at the status codes in his logs, because 501 and 529 are excluded from the server-error rule.